**Q: I'm new to writing Claude Code extensions. How can a skill refer to its own folder, and can a plugin live in a subfolder of a bigger repo?**

Claude Code 2.1.69 addressed both needs. For skills, it added a variable that lets a skill reference its own directory in the content of its SKILL.md file:

```
${CLAUDE_SKILL_DIR}
```

For plugins, the release added a plugin source type named `git-subdir`. A source of that type points to a subdirectory within a git repo, which fits the case of a plugin kept in a subfolder of a larger repository.